A technical writer has a proofreading helper in mind that she wants in every repository she touches. Her colleague wants a test-writing helper that everyone on one project can use. They need to know where each definition goes.

In Claude Code these are custom subagents, specialists that are defined once as markdown files. Anthropic's guide gives two locations:

```
.claude/agents/
~/.claude/agents/
```

The first, `.claude/agents/`, is project-level and shared with the team, so the test writer belongs there. The second, `~/.claude/agents/`, is user-level and available across all projects, which suits the proofreader. Each custom subagent gets its own system prompt, its own tool permissions and, optionally, its own model. Once the file is in place, Claude delegates to the subagent automatically whenever a task matches its description.